For accounting data, the report-builder skill in Anthropic's Small Business plugin uses whichever ledger is connected: MYOB, NetSuite, QuickBooks, Xero or Zoho Books. From the ledger it pulls P&L (profit and loss) lines, revenue, expenses, AR (accounts receivable) aging, AP (accounts payable), and class and location splits. MYOB is more limited, providing only P&L, AR and payables, three financial years back. When two ledgers are connected, the skill has Claude ask which is the source of record and take totals from that one.